**For a GitHub repo in a Claude Managed Agents session, is the branch just a `branch="main"` string? And where do the token and folder go?**

The branch is chosen with a `checkout` object: `{"type": "branch", "name": "main"}`. A `github_repository` resource has three more fields besides `type`. `url` points at the repository, `mount_path` sets where it is mounted (for example `/workspace/repo`), and `authorization_token` carries the GitHub token, read from an environment variable. In Python:

```python
import os

repo = {
    "type": "github_repository",
    "url": "https://github.com/owner/repo",
    "mount_path": "/workspace/repo",
    "authorization_token": os.environ["GITHUB_TOKEN"],
    "checkout": {"type": "branch", "name": "main"},
}
```

Pass it as `resources=[repo]` to `client.beta.sessions.create`, together with the agent and `environment_id`.